Notification of the affected user follows when Anthropic acts on a copyright report about someone using Claude. Anthropic notifies that user, where it can identify them, and gives the reasons for its action. Anthropic may also tell the user the name of the rightsholder and the work that the report identified, so those two details can become known to the person who was reported.